A sale of Anthropic shares that lacks approval from Anthropic's Board of Directors is void, and it will not be recognized on the company's books and records. The same outcome applies to a transfer that is not a sale, and to a deal covering only an interest in the stock. It makes no difference whether the shares are common or preferred, since both classes are covered. The rules that produce this result are the transfer restrictions contained in Anthropic's bylaws.